A bakery-ordering assistant logs token-renewal outcomes, and its developer needs a rule for which ones mean "this may have worked, but the answer vanished." For Linked billing (Claude Platform OAuth, beta), Anthropic's Python sample calls such a first request lost. One trigger is any `httpx2.TransportError` other than `httpx2.ConnectError` or `httpx2.ConnectTimeout`, since those two mean nothing was sent. The other is this check:

```python
def is_lost(response: httpx2.Response) -> bool:
    if response.status_code < 500:
        return False
    refused = (
        response.status_code == 503
        and error_body(response).get("type") == "error"
        and "retry-after" in response.headers
    )
    return not refused
```

`error_body` returns the JSON body as a dict, or an empty dict. Statuses below 500 never count as lost. From 500 up, everything does, apart from a `503` refusal. Both marks are required: `"type": "error"` at the body's top level and a `retry-after` header. A `503` missing either is lost.